`claude_code_self_hosted_runner_turn_api_errors_total{error_kind}` counts the turns that ended on an API error. It is one of the Prometheus series served by the Claude Code self-hosted runner, the process that executes cloud sessions on your hosts. The `error_kind` label names the kind of error, with values such as `claude_code_version_too_old`, `tls_untrusted_ca`, `429` or `5xx`. The metric requires Claude Code v2.1.341 or later, and self-hosted environments are in public beta on Team and Enterprise plans.